**If our bucket goes down over a weekend, Anthropic just falls back to its own storage, doesn't it?**

There is no such fallback. When a write to a customer-owned bucket for Enterprise Frontier Safeguards (EFS, in beta) fails, Anthropic retries it. You have about 46 hours from the request to restore the bucket, and you need to keep each workspace on that bucket, or you can lose the data.

By about 72 hours after the request, Anthropic stops retrying and then deletes the data. Nobody can recover it, and it doesn't go to Anthropic-managed storage. Plan against the 46-hour figure, and restore a failed bucket as soon as you can.